`BASE_TOOLS` is the list of messaging tools in the Claude Cookbook's async multi-agent orchestration recipe, which uses the Anthropic Python SDK. It contains two tool definitions, `send_message` and `wait_for_message`. Every agent receives both, whether it belongs to the fixed N-agent team pattern or to the async subagents pattern.

```python
BASE_TOOLS = [SEND_MESSAGE, WAIT_FOR_MESSAGE]
```

`SEND_MESSAGE` and `WAIT_FOR_MESSAGE` are the Python dicts that define the two tools, each with a name, a description and an input schema.